# Decision guide: where to install a Claude Code plugin that has `userConfig` options

A Claude Code plugin can declare `userConfig` options, values that the person installing it supplies. An option may be marked `required` and may have a `default`. Whether the install asks for values depends on where it runs, so choose the install route by how you want to provide them.

| Install route | Does it ask for values? |
|---|---|
| `/plugin install <plugin>` in a session | Yes, a dialog opens when a `required` option has no `default` and isn't set yet |
| Discover tab in `/plugin` | Yes, under the same condition |
| Manage plugins dialog in the VS Code extension | Yes, a form after install covers unset `required` options without a `default` |
| `claude plugin install` in the shell | No |

**To be prompted in the terminal,** install from inside a session with `/plugin install` or the Discover tab.

**To stay in VS Code,** use Manage plugins, and open the plugin's options form for any options that the post-install form doesn't cover. Before v2.1.285, installing there showed no options form, so on those versions set the values from a terminal session with `/plugin configure <plugin>@<marketplace>`.

**To install without starting a session,** use the shell command and pass values yourself. It saves each `--config KEY=VALUE`, one flag per option:

```shell
claude plugin install my-plugin@my-marketplace --config api_url=https://example.com
```

When options are still unset after a shell install, the command can print this line, where N is the count:

```text
N userConfig options not yet set — run /plugin configure <plugin>@<marketplace> in Claude Code, or pass --config KEY=VALUE.
```

If any of the counted options is required, `(M required)` appears directly after `not yet set`.